`{ transform: false }` is an option accepted as the second argument of `jsonSchemaOutputFormat()`, the Claude TypeScript SDK helper that passes a plain JSON schema to `client.messages.parse()` for structured outputs (responses that follow a schema sent with the request). Setting it sends the schema to the Claude API unchanged. Without it, the helper applies its default and transforms the schema in the same way as `zodOutputFormat()`, the SDK's Zod-based helper.

```typescript
import { jsonSchemaOutputFormat } from "@anthropic-ai/sdk/helpers/json-schema";

// schema holds a plain JSON schema
const transformed = jsonSchemaOutputFormat(schema);
const unchanged = jsonSchemaOutputFormat(schema, { transform: false });
```